**I copied the parameters from my authorization step into the refresh call, scopes included. Is that why it fails?**

Probably, if the error is `invalid_scope`. A Linked billing refresh request on Claude Platform OAuth (beta) must not carry a `scope` parameter, and `auth.claude.com` answers `invalid_scope` when it does. Remove the parameter and send the request again.

Should the error remain with no `scope` in the request, look at the second cause: `billing:attribution` is no longer on your app. The same error code covers both situations. Either way nothing was revoked, so the customer's refresh token can be sent again once the cause is fixed, and no relinking is needed.